**Team-editable wiki page versus the user's own instructions file: can both go in a user message?**

Only the second. The test is whether your user expects Claude to trust the text. A file the user expects Claude to follow may be placed in a user message. A page that other people can edit is text the user wouldn't expect Claude to trust, so it is delivered only in a `tool_result` block, and stored memory falls under the same rule. The question usually comes up when a Claude API integration moves content out of `system` to keep `thinking` blocks valid on models with preserved thinking, such as Claude Fable 5.2.